**Q: The approval email from Anthropic arrived this morning, so I told my team that the data retention exemption is live for our vendor's support tool. Did I jump the gun?**

Yes. Approval doesn't activate it. The data retention exemption, under which Covered Models (models that require data retention) run under the vendor's Legacy zero data retention (Legacy ZDR), starts applying only once the vendor moves your company's requests.

Do two things: let the vendor know that Anthropic approved you, and ask the vendor when the move is done. There are no terms for you to accept along the way.

Keep the limits in mind as well. The vendor must have Legacy ZDR and must have completed its own steps with Anthropic, and Cyber Verification Program requests aren't covered.